**I like having a person sign off on things. Should I add a Claude Code hook that asks for human approval while Claude is writing the code?**

Save it for later in the lifecycle. Claude Academy's AI-native SDLC playbook places a hook that asks a human for approval with the gates in Stage 5: Deploy, not in the build phase. An approval prompt during the build puts a person back on the critical path of all the sessions running in parallel.

Build-phase hooks suit other work: blocking edits to protected paths, running the formatter and linter after file edits, keeping credentials out of the diff, and backing a skill whose policy has to hold without exception. They should be fast and scoped to the file that changed.